A platform engineer has a few policy lines that take judgment, such as whether a pictured person looks too young. His first draft calls a model in the middle of rule evaluation, once per judgment, and his evaluator can no longer be tested on fixed inputs.

The pipeline in the Claude Cookbook guide "Content policy enforcement with Claude" puts the judgment earlier. The compiler turns such a clause into a derived field, a boolean-or-null entry under `derived_fields` with a `judge` question. Claude answers that question during the same single extraction call that reads text and image into every other typed field. The Python rule engine then receives the answer as an ordinary value and never calls a model, so it stays a pure function of rules, fields and context. When the judgment comes back null, the engine treats it as unknown and the content still routes to review.